The team behind a legal-research assistant fetches its agent definitions with raw HTTP calls, and someone keeps forgetting which opt-in header those calls need. The Anthropic CLI, `ant`, takes that job over. Beta resources, namely agents, sessions, environments, deployments, vaults and memory stores, live under the `beta:` prefix. When a command uses that prefix, the CLI automatically sends the right `anthropic-beta` header with the Claude API request.

```sh
ant beta:agents retrieve --agent-id agent_01...
```

No header appears in this command, and the team should not add one by hand. The exception is a deliberate override: to send a different beta header than the one `ant` selects, they pass `--beta <header>`. For ordinary work on these six resource types, typing the prefix is enough.